`Authorization: Bearer $ANTHROPIC_COMPLIANCE_API_KEY` is the header that Anthropic's example request uses to authenticate to the Download artifact content endpoint in the Claude API's Compliance API. The key comes from the shell variable `ANTHROPIC_COMPLIANCE_API_KEY` and is sent as a bearer token. That example leaves out `x-api-key`, a header that is optional on this endpoint.

```bash
curl https://api.anthropic.com/v1/compliance/apps/artifacts/$ARTIFACT_VERSION_ID/content \
    -H 'anthropic-version: 2026-10-21' \
    -H "Authorization: Bearer $ANTHROPIC_COMPLIANCE_API_KEY"
```